**Q: I assumed that adding an advisor to the roster gives every subagent access to it. Is that how Claude Managed Agents works?**

No, only the primary thread consults the advisor. In a Claude Managed Agents session (beta, `managed-agents-2026-04-01`) whose `multiagent.agents` roster has both specialists and an `{"type": "advisor", "model": ...}` entry, the coordinator's primary thread is the one that gets the `advisor` tool. The specialists it spawns run without an advisor of their own. Suppose a research coordinator delegates to two specialists and then synthesizes their reports: the coordinator can ask the stronger model for guidance mid-turn, while the two specialists do their work with no such option. When the coordinator consults, the platform puts the conversation so far in front of the advisor model and returns its guidance to the coordinator.